**I send two documents in one Claude API request with citations on. How do I tell which one a quote came from?**

Read the citation's `document_index` field. It follows the order in which you sent the documents: the first is 0 and the second is 1.

For example, a customer asks whether a blender that broke after a month can be returned or is covered. Your app sends the returns policy first and the warranty second. The quote "Opened blenders can be returned within 15 days." comes back with `document_index` 0, and "The motor is covered for two years." comes back with `document_index` 1. Swap the order of the documents in the request, and those index values swap too.